**UserPromptSubmit, SessionStart and SessionEnd hooks in Claude Code**

UserPromptSubmit, SessionStart and SessionEnd are three hook events that Claude Code added between versions 1.0.54 and 1.0.85. UserPromptSubmit came first, in 1.0.54, a release that also added the current working directory to hook inputs. SessionStart followed in 1.0.62 as the hook for new session initialization. SessionEnd was introduced in 1.0.85.